A 22% federal bracket rate is the default in Anthropic's Small Business plugin when a user hasn't given their own bracket, and Claude is told to flag it openly as an assumption; the rate is meant to suit the business type and estimated annual income. Adding self-employment tax to the resulting federal income tax gives total annual liability. Subtracting payments already made and dividing by the quarters still ahead yields the quarterly payment. The tax-season-organizer skill defines these steps.